**Q: SEP-2575 is marked Final. Can I implement stateless MCP straight from it?**

Use it for background, and implement from the specification. SEP-2575, "Make MCP Stateless" (created 2025-06-18), is preserved as a historical record of the design as accepted. The authoritative, up-to-date requirements for the Model Context Protocol are in the current specification at modelcontextprotocol.io/specification and its changelog. The two have already diverged. After finalization, PR #3002 made `io.modelcontextprotocol/clientInfo` optional request metadata, introduced `io.modelcontextprotocol/serverInfo` in result `_meta`, and removed the top-level `DiscoverResult.serverInfo` field. PR #2953 gave `subscriptions/listen` a result for server-initiated graceful closure. The SEP remains useful for understanding the motivation and the alternatives that were considered.